A Claude Code session may start with an agent attached, with a Claude project named, with both, or with neither. The Compliance API's `ccr_session_created` activity, returned by `GET /v1/compliance/activities`, reflects this by leaving out whichever field does not apply at creation. The attached Claude Code agent is reported in `agent_id` and the named project in `claude_project_id`. This excerpt shows a session that had both:

```json
{
  "type": "ccr_session_created",
  "session_id": "cse_01HX...",
  "agent_id": "cagt_01HX...",
  "claude_project_id": "claude_proj_01HX..."
}
```